No change should reach production code unread, and an engineer who distrusts AI for that reason holds a position the Claude Code champion kit accepts. The bar that applies to every pull request can be kept: the engineer sees the intended changes before any edit, approves them, and then reviews the diff as usual. In Claude Code the preview step is plan mode, entered with Shift+Tab, and demonstrating it on a real file is the suggested evidence.